Two reports built from one key ID can disagree in the Usage and Cost Analytics API, a beta API on Claude Platform, because two filters accept that ID. A count limited to requests credited to the key itself comes from `actor_ids[]`. A count of all traffic the key authenticated, including requests credited to a linked user or service account, comes from `api_key_ids[]`. If the second report should also cover requests made without any API key, add a blank value, written `api_key_ids[]=`, beside the key IDs.